**I'm fairly new to Claude Tag. People mention a channel's "memory". What is that, and does removing the channel make Claude forget everything it picked up there?**

Channel memory is what Claude keeps about a Slack channel between sessions. Removing the channel from Claude Tag deletes that memory, and you can't undo the removal.

"Everything" goes too far, because some data can remain. That includes workspace notes that Claude saved from the channel, files on your self-hosted runners, and the memory and other data of a channel shared across an Enterprise Grid. This holds for a removal by an organization owner in claude.ai and for one through the Claude Tag API, which is a beta limited to Claude Enterprise organizations.